**Q: I finished Claude Science set-up on our Enterprise plan, but no plugins turned on and no connectors showed up. What did I miss?**

Probably the groups. If you limited the standalone Claude Science app by role, **Only certain groups** starts selected in Enterprise set-up. When you keep that option, no connectors are added, and no plugins turn on until you add groups at the end of set-up.

You can still add groups later. Go to **Organization settings > Claude Science** and select **Set access** next to each set of plugins. If you use custom roles, also check in **Organization settings > Roles** that these members have **Chat**, **Code execution and file creation**, and **Chat and Cowork unified**.